The Batches API, in full the Message Batches API, exchanges speed of response for a lower bill on Claude Platform. Developers post Messages API requests to `POST /v1/messages/batches`, and the platform handles them asynchronously. Every token used is charged at 50% of the standard price. For most batches the work is done within 1 hour, and processing runs for 24 hours at most.